The analyst at a sequencing core facility gets single-cell chromatin data in two forms: folders from the 10x Genomics pipeline, and projects that collaborators built in R. She needs both in Python.

The PeakVI reference in the scvi-tools skill of Anthropic's Bio-Research plugin covers each route. PeakVI is a deep generative model for single-cell ATAC-seq data. Cell Ranger ATAC from 10x Genomics yields a peak-cell matrix, usually in filtered_peak_bc_matrix format, which scanpy loads from an h5 file or an mtx folder:

```python
import scanpy as sc

adata = sc.read_10x_h5("filtered_peak_bc_matrix.h5")

# Or from mtx format
adata = sc.read_10x_mtx("filtered_peak_bc_matrix/")
```

ArchR and Signac data must be exported first. For ArchR, the reference shows this R call, after which the exported files are read in Python:

```r
saveArchRProject(proj, outputDirectory="atac_export", load=FALSE)
```

For Signac, she exports the peak matrix and the metadata.